**We have several Azure services calling Claude, each with its own managed identity. Can I save some setup and cover them all with one federation rule?**

Create a separate rule for each managed identity instead. In Workload Identity Federation, a federation rule determines which Microsoft Entra tokens can be exchanged for an Anthropic access token to the Claude API. With one rule per identity, you can revoke a single workload's access and leave the others unaffected. For example, with three services, write three rules, each setting `claims.oid` to the full object ID of its own managed identity. If one service's Entra token leaks, disable only that service's rule.